# Troubleshooting: a footnote links to the wrong search result

**Setup.** A Python application calls `claude-opus-5-6` through the Claude Messages API. It places a pre-fetched `search_result` block in the first user message, and a custom tool returns another inside a `tool_result`. Mixing the two delivery methods in one conversation is supported, and one answer can cite both.

**Symptom.** Looking up `search_result_index: 1` in the list of tool hits gives the wrong document or an index error.

**Cause.** The application numbers tool hits from 0 on their own. The API numbers all `search_result` blocks in request order, wherever they came from: here the pre-fetched block is 0 and the tool's block is 1.

**Fix.** Keep one list in conversation order. The typed helpers come from `anthropic.types`, and `knowledge_base_tool` is the application's definition of `search_knowledge_base`.

```python
from anthropic import Anthropic
from anthropic.types import (
    SearchResultBlockParam, TextBlockParam,
    ToolResultBlockParam, ToolUseBlockParam,
)

def result(url, title, text):
    return SearchResultBlockParam(
        type="search_result", source=url, title=title,
        content=[TextBlockParam(type="text", text=text)],
        citations={"enabled": True},
    )

hours = result("https://example.com/hours", "Hours", "The museum opens at 9:00.")
tickets = result("https://example.com/tickets", "Tickets", "Children enter free.")
in_request_order = [hours, tickets]  # indexes 0 and 1

call_id = "toolu_01A09q90qw90lq917835lq9"
response = Anthropic().messages.create(
    model="claude-opus-5-6",
    max_tokens=1024,
    tools=[knowledge_base_tool],
    messages=[
        {"role": "user", "content": [hours, TextBlockParam(
            type="text", text="When do you open, and do children pay?")]},
        {"role": "assistant", "content": [ToolUseBlockParam(
            type="tool_use", id=call_id, name="search_knowledge_base",
            input={"query": "child tickets"})]},
        {"role": "user", "content": [ToolResultBlockParam(
            type="tool_result", tool_use_id=call_id, content=[tickets])]},
    ],
)
```

The `tool_use_id` repeats the `id` of the `tool_use` block, and the helper enables citations on both results, since mixed settings cause an error. Each citation also repeats `source` and `title`, which can serve the footnote directly. This pattern is specific to the Messages API: Managed Agents accepts search results only in tool results.